# With and Without the Knowledge Graph: Two Paths Through `k12-check-for-understanding`

The `k12-check-for-understanding` skill builds short formative math checks for teachers. It is published in Anthropic's anthropics/k12-teacher-skills repository under Apache-2.0, with 2026 copyright held by both Anthropic, PBC and Learning Commons (full terms are in the LICENSE and NOTICE files). It can use the Learning Commons Knowledge Graph, a connector that gives Claude access to academic standards, but it works fully without it.

Step 0 decides the path: Claude silently checks whether Knowledge Graph tools such as `find_standard_statement` are available. The result governs Step 2, where the check is grounded in the standard.

| | Connected | Not connected |
|---|---|---|
| Basis for the standard | Tool calls, following `references/learning-commons-kg.md` | The standard as Claude knows it |
| Key requirement | Call before designing anything | Add a footer to the teacher guide |
| Warning | Not calling is a critical failure | Say nothing about what was or wasn't retrieved |

The footer for the unconnected path reads: "The standard, progression, and common errors here reflect general best practice." The skill forbids inventing Knowledge Graph citations or citing research that Claude hasn't seen.

Two things stay the same on both paths. For any math request, `references/math.md` must be read in Step 0, and item design without it is a critical failure. The teacher also never hears about the machinery. Steps, lookups and connectors, learning components, checks, file names and formats stay invisible in every message, progress notes included. Updates run a sentence or two in a teacher's words and cover the topic, the grade, what students will be asked to do and what the teacher is getting.